A developer building a reseller portal for a meeting-notes product is mapping a customer's profile to the portal's database. He sees two similarly named fields under `programs` and has started wiring both into the column that shows safeguards approval.

Only one belongs there. On a Claude Platform user profile, `programs.efs` reports the customer's status in Enterprise Frontier Safeguards (EFS), the program his company offers to its customers. The other field, `programs.edc`, reports Enterprise Data Controls, which a platform can't offer to its customers. It doesn't apply to this tracking.

His mapping should ignore `programs.edc`. It retrieves each profile with `GET /v1/user_profiles/{id}`, stores `programs.efs.status` (`pending`, `active`, or `rejected`), and stores the `active` or `inactive` status of each entry under `programs.efs.features`.